`build-agent`, the skill in Anthropic's Small Business plugin for turning a routine into a reusable skill, ranks one starting point as the best: the owner has just walked through the task in the current conversation. In that case the transcript is the specification, and Claude is told to extract it rather than interview the owner again. The skill regards the owner's corrections as the most valuable part of the transcript, since they encode judgment the owner would never have thought to state.